The wait for a cold restart when opening a session after an update was removed in Claude Code 2.1.163, which had background agent sessions move to the new version on their own, in the background. The release also settled where a dispatched session begins: it uses the directory from which the agent view was opened. That rule applies when dispatching from the state-grouped view of `claude agents`.